A team lead planning a first report on a newly covered stock has to tell an associate how many figures to produce and which ones cannot be dropped if time runs short.

The initiating-coverage skill in Anthropic's anthropics/financial-services repository sets those numbers in Task 4 (Chart Generation). The minimum is 25 required charts. Between 1 and 10 optional charts may be added, for 26-35 in total. Four charts are mandatory:

- chart_03, Revenue by Product, a stacked area chart
- chart_04, Revenue by Geography, a stacked bar chart
- chart_28, DCF (discounted cash flow) Sensitivity, a heatmap
- chart_32, Valuation Football Field, a horizontal bar chart

The Task 4 reference calls these four critical for the report's valuation and financial analysis sections. They belong to the 25, so the remaining required charts are still owed.